A product manager at a logistics firm keeps seeing agent demos that begin a job well and then stall before the end. She wants one talk that she can recommend to her team, covering what models can now do by themselves and how those abilities add up to completed work.

A session of Code w/ Claude 2026 called "The expanding toolkit" matches that request. Its description lists three things that it does. It walks through capabilities that have moved into the model, such as reliable tool use and context management. It shows what changed between model generations. It also demonstrates how those capabilities compose, meaning combine, into "agents that finish work instead of just starting it." The third part speaks most directly to her team's problem of jobs left half done.